**The `user` message during unfinished server work**

The `user` message in a Claude Messages API request is restricted while any of three things is unfinished: a server tool call, an MCP connector call, or a run of Claude's code. In that state it can contain `tool_result` blocks and nothing else. An application with async tools should store any text from the user and send it once a response leaves none of the three unfinished.